`$message->content` in the Anthropic PHP SDK is an array of blocks of different types. When the response includes extended thinking, one or more `ThinkingBlock` objects (`Anthropic\Messages\ThinkingBlock`) sit ahead of the `TextBlock`. Code walks the array and reads the property that suits each block: `thinking` for a `ThinkingBlock`, `text` for a block whose `type` is `'text'`.

```php
use Anthropic\Messages\ThinkingBlock;

foreach ($message->content as $block) {
    if ($block instanceof ThinkingBlock) {
        echo "Reasoning: {$block->thinking}\n";
    } elseif ($block->type === 'text') {
        echo "Reply: {$block->text}\n";
    }
}
```